**How to Take a Support Issue from Session to Article with LogMeIn Resolve in Claude**

These steps use the LogMeIn Resolve connector, which brings an IT team's Resolve environment into Claude. Each capability is as the connector's marketplace listing describes it.

1. **Start from the right account.** The connector works on behalf of whichever technician is signed in and keeps to that user's existing Resolve permissions.

2. **Begin remote support.** Ask Claude to set up a remote support session and send the invitation. The listing says both can be done without leaving the conversation. Session actions are among those you approve yourself. The tool list includes `close_remote_support_session`.

3. **Apply work across devices if needed.** When the same task must reach more of the fleet, the connector can run scripts and Remote Execution jobs. Afterwards, ask for their status in the conversation, since the listing says no separate console has to be opened.

4. **Write it down while it is fresh.** Ask Claude to turn the resolved issue into a Knowledge Base article. The Knowledge Base tools include `create_kb_draft`, `create_kb_document` and `create_kb_folder`, and the matching `delete_kb_draft`, `delete_kb_document` and `delete_kb_folder`.

5. **Know which steps need approval.** The listing states that read actions never change data, whereas creates, updates and session actions are yours to approve. In this sequence, starting the session and creating the article both fall under that approval.